Is there some part of Claude's beta feature for sandboxed agent sessions that qualifies for HIPAA even though the rest does not? No. The ineligibility reaches all sub-features, so cloud sandboxes, where each session gets a fresh Linux container, are covered along with everything else. The product that carries this across-the-board HIPAA ineligibility is Claude Managed Agents.